Marguerite's Model Context Protocol (MCP) server relies on sampling, and she heard at a meetup that some protocol features are being phased out. She wants the written record before planning next quarter's work.

Three Specification Enhancement Proposals (SEPs), the documents that propose major MCP changes, are relevant. SEP-2577, "Deprecate Roots, Sampling, and Logging", is a Standards Track SEP created 2026-04-14, and its title names the feature she uses. SEP-2596, "Specification Feature Lifecycle and Deprecation Policy", is a Process SEP created 2026-04-17. SEP-1577, "Sampling With Tools", is an earlier Standards Track SEP created 2025-09-30. All three are Final, meaning finalized with the reference implementation complete.

The numbers 1577 and 2577 differ by one digit, so Marguerite should check which she opens. On the MCP docs site they are at `/seps/2577`, `/seps/2596` and `/seps/1577`.